**Approving a plan in Claude Code**

"Approve" is the option a user selects in Claude Code once a plan from plan mode looks good. Selecting it accepts the plan and lets Claude work through the plan's list items. How Claude proceeds from there is determined by the permission mode, which offers three behaviors:

- asking the user at each step
- auto-accepting file edits
- running in auto mode, with a background safety check screening most actions